Creating an invoice, approving it and downloading it as a PDF correspond to the tools `create-invoice`, `approve-invoice` and `download-invoice-pdf`. Credit notes are covered by `create-credit-note`, `approve-credit-note` and `allocate-credit-note`, and payments by `create-payment`. All seven names appear among the tools of Meridian Connector for Xero, a plugin listed in the Claude marketplace for delegating client accounting work to Meridian Starter.